Debugging a broken OAuth credential in a Claude Managed Agents vault (beta) raises two questions: where the MCP handshake failed, and what happened when a refresh was attempted. The response from `mcp_oauth_validate` has a field for each. The failed handshake step is in `mcp_probe`, for example method `initialize` together with its `http_response`. The refresh outcome is in `refresh`, for example status `no_refresh_token`. Alongside them sit `credential_id`, `vault_id`, `validated_at`, `has_refresh_token` and the top-level `status`. The object's `type` is `vault_credential_validation`.